**Checklist before sending a loop-wide token countdown**

Three conditions must hold for Claude to receive a running token countdown across an agentic loop. The call goes through the Messages API. The model is one that supports the feature, for example Claude Opus 4.7, Claude Opus 5 or Claude Fable 5.2 on the Claude API. And the request opts in to the beta, which in the Python SDK is done on the `client.beta.messages.stream` call:

```python
betas=["task-budgets-2026-03-13"]
```

That string is the beta header for task budgets, the feature configured in `output_config.task_budget`.